Which models can a legal-discovery tool use if Claude should keep answering a paralegal while an hour-long document index builds? The team runs different steps on different Claude models and wants an allowlist in its configuration.

The feature is async tools on the Claude Messages API: the application answers a slow custom tool with a `tool_result` whose `status` is `"running"` and sends the outcome afterwards. Claude Opus 4.8 and newer models support it:

```
claude-fable-5-2    claude-mythos-5-2
claude-fable-5-1    claude-mythos-5-1
claude-fable-5      claude-mythos-5
claude-opus-5-6     claude-opus-5-5
claude-opus-5       claude-opus-4-8
claude-sonnet-5-6   claude-sonnet-5-5
claude-sonnet-5     claude-haiku-5-5
```

An older model returns a 400 error for a request that has the wait tool, a running result, or a later result for the same call. For a model newer than these fourteen, the team can read `capabilities.async_tools.supported` from the Models API on the Claude API.